Last week Hana, a coding tutor on a Max plan, posted a link to a Claude Code walkthrough for her students. She stopped sharing it over the weekend, turned sharing back on Monday, and now the class says the old link is dead. She tried pasting the URL from her browser's address bar, and that failed for them too.

Both attempts hit the same problem: an invalid link. A **Public** link to a Claude Code session changes when you stop sharing and then share again, so last week's URL is out of date. And the share link may not match the address shown in the browser, so copying from there isn't reliable.

Hana should open **Share** at the top of the session, copy the current link there, and send that one to her students.